An events agency has asked Dmitri for a panel-discussion page where whoever is talking fills the main frame and the other panelists sit in a small row.

He can follow the `SpeakerView` class in the Custom Video guide of the partner-built Zoom plugin, kept in Anthropic's knowledge-work-plugins GitHub repository. The Zoom Video SDK example draws the active speaker large:

```javascript
setActiveSpeaker(userId) {
  if (this.activeSpeaker === userId) return;

  this.activeSpeaker = userId;

  stream.renderVideo(
    this.mainVideo,
    userId,
    1280, 720, 0, 0, 4  // High quality
  );

  this.updateStrip();
}
```

The main frame uses 1280x720 at quality 4, the high end of the 1 to 4 scale. The `updateStrip()` method filters out the active speaker and draws everyone else as 160x90 thumbnails at the lower quality 1, placed side by side. The first line returns early when the new speaker is already the current one, so nothing is re-rendered in that case.